RFC 7636 is the document that the Zoom plugin's `zoom-oauth` skill cites for the mechanism it recommends to public clients, the mobile apps and SPAs that cannot keep secrets. The mechanism's full name is Proof Key for Code Exchange. Said aloud it sounds like "pixy", according to the skill's terminology table, and in writing it is abbreviated PKCE.